The Claude judge in the recorded end-to-end evaluation of the Claude Cookbook guide "Retrieval augmented generation" (July 2, 2024) was Claude 3.5 Sonnet, and it graded on substance. It compared each Generated Answer, produced by the retrieval augmented generation system, with a reference Correct Answer. Different wording did not cost an answer its passing grade, and neither did extra detail. Two conditions applied: the Generated Answer could not contradict the Correct Answer, and it could not leave out critical information. Answers that met both were marked `<is_correct>true</is_correct>`.